Ingrid, a systems administrator at a university library, is preparing to connect an AI agent to the team wiki. She reads through the add-on's files looking for the step where she creates and pastes in an access key, and finds no such step.

The omission is by design. The plugins in the GitHub repository anthropics/claude-tag-plugins, built for @claude (Claude Tag), contain no auth setup instructions, because authentication is handled by the runtime. The runtime injects credentials into outbound requests.

Ingrid will still see environment variables referenced in the plugins, such as `$DD_API_KEY`, `$ATLASSIAN_API_TOKEN` and `$BQ_TOKEN`. These exist only to keep requests well-formed, and they may hold placeholder values. A placeholder in `$ATLASSIAN_API_TOKEN` is therefore an allowed state, since the credential comes from the runtime's injection and not from that variable.